Before starting a batch of tests against Claude, a freelance developer wonders whether his account can send that many requests. He is working with the Text-to-SQL cookbook in Anthropic's claude-cookbooks repository, whose `evaluation` directory contains a test suite run with Promptfoo, an evaluation tool.

The README for that suite speaks to his worry. It warns that running the full evaluation suite may require higher than normal rate limits, meaning the caps on how much API traffic an account can send. Its suggestion is to "consider only running a subset of tests in promptfoo." The test cases are defined in the Tests section of `promptfooconfig.yaml`, so that file is where he can see which tests the suite contains before deciding how many to run.